On an embedded engineer's laptop, a Claude Code plugin finds the cross-compiler through a variable exported in his shell profile. Under test, the plugin behaves as though the variable were never set.

This is how `claude plugin eval` (Claude Code v2.1.269 or later) isolates runs: most of the shell environment is withheld. A run inherits only an allowlist:

- basics such as `PATH` and locale
- proxy and certificate settings
- the variables that select and authenticate your model provider
- most `ANTHROPIC_*` and `CLAUDE_CODE_*` configuration
- `EVAL_*` variables

Anything else, a toolchain setting included, has to be exported under an `EVAL_*` name before he starts the suite:

```bash
export EVAL_TOOLCHAIN_DIR=/opt/arm-toolchain
```

The plugin needs to look for that name, because the original variable still stays behind in his shell.